`workflows` mirrors `subagents` in structure inside the `multiagent_20261001` object, which configures multiagent behavior for the beta `anthropic_beta_agent` resource in the Anthropic Terraform provider. Both wrap a `predefined_agents` list in `enabled`. The lists serve different ends: under `workflows` it holds the agents a workflow can use, while under `subagents` it holds the Claude Managed Agents agents that this agent can delegate to.

```hcl
multiagent = {
  multiagent_20261001 = {
    subagents = { enabled = { predefined_agents = [{ agent = { id = anthropic_beta_agent.researcher.id } }] } }
    workflows = { enabled = { predefined_agents = [{ agent = { id = anthropic_beta_agent.reporter.id } }] } }
  }
}
```